**I'm new to managed agents and want the tools to run on my own infrastructure. What does the TypeScript SDK give me for that?**

The Anthropic TypeScript SDK has three building blocks, all under `client.beta`, for serving managed-agents sessions from a self-hosted environment:

- `client.beta.environments.work.worker({ ... })` is the full worker. It polls for work, sets up each session, runs your tools and keeps the work item alive.
- `client.beta.environments.work.poller(...)` only polls, claiming work items and yielding them.
- `client.beta.sessions.events.toolRunner(...)` is the session tool runner, which runs the tool calls a session is waiting on and posts the results.

The worker covers the whole job. If you want to observe each tool call or manage the work lifecycle yourself, drive the poller and the session tool runner directly instead.